**Q: My instinct is that OAuth handling and decrypting the Zoom app context belong on the server, not in the frontend. Does the Zoom plugin's Contact Center guidance agree?**

Yes. The partner-built Zoom plugin for Claude, in Anthropic's knowledge-work-plugins repository, states in its Contact Center security and identity guidance: "Keep OAuth and app context decryption on backend where possible."

The words "where possible" make this a recommendation with a condition rather than an absolute rule. It sits beside two related points: use explicit user/session identity refresh paths (`authorize`, `getAppContext`) for Contact Center app scenarios, and do not depend on the `x-zoom-app-context` header for PWA (progressive web app) flows.